Tallying plugin content scans from feed entries undercounts them, because a scan that ends `errored` adds nothing to the Compliance API Activity Feed. Only scans reaching `status: completed` are reported for a Claude Enterprise organization's plugins, and they are reported for every `assessment` value alike. The entry that those completed scans produce is called `claude_plugin_security_scan_completed`.